Mei is a consultant drafting a security roadmap for a logistics firm. Her client wants to know which published government documents stand behind the verify-everything approach she recommends, and when each came out.

Two publications answer the question. NIST published SP 800-207 Zero Trust Architecture in 2020. The National Security Agency (NSA) followed with its Zero Trust Implementation Guides, abbreviated ZIGs, in 2026. Zero Trust is the approach that replaces perimeter-based security with trusting nothing, verifying everything and assuming breach has already occurred.

Anthropic's guide on Zero Trust for AI agents cites both and describes them as concrete guidance produced by the industry's shift away from perimeter-based security. In the guide's view, the two frameworks together codify a set of principles that redefine how organizations approach security. Mei lists them in order: NIST in 2020, NSA in 2026.